**Diagnosing Claude Code without opening a session**

A version number shows that Claude Code runs, but some questions need more detail. Is the install healthy? Does a settings file have validation errors? How did the most recent recorded update attempt end? One shell command answers these, and it lists warnings together with suggested fixes. Its diagnostics are read-only, and no session starts when you run it. That command is `claude doctor`, the deeper check compared with `claude --version`.